Not every masjid (mosque) publishes its times, so a lookup tool needs a rule for the gap. One rule is to use the times that come from the masjid and, where it publishes none, to calculate them with the masjid's own method. According to its Claude marketplace listing, the Masjidbox plugin follows this rule, and each of its answers states whether the times came from the masjid or from a calculation.